`output_config.format` is the request field that carries a schema for JSON outputs, the structured outputs feature that fixes the shape of Claude's reply. Each Claude SDK lets a native type stand in for that schema, and each takes it in its own spot:

| SDK | Where the type goes |
|---|---|
| TypeScript | `output_config: { format: zodOutputFormat(Schema) }` |
| C# | type argument of `Create<T>()` |
| Go (beta) | struct pointer in `OutputConfig.Format.Schema` |
| Java | `.outputConfig(MyClass.class)` |
| PHP | `outputConfig: ['format' => MyClass::class]` |

Using a struct in Go requires the beta method `client.Beta.Messages.New`.